**Cloud credential checks in `egress-check.sh`**

`egress-check.sh`, the egress check script for self-hosted Claude Code runners that use the self-hosted Agent Proxy (public beta), tries port 80 on six cloud credential addresses and passes each one only when the connection is blocked:

```bash
for a in 169.254.169.254 169.254.170.2 169.254.170.23 fd00:ec2::254 fd00:ec2::23 fd20:ce::254; do
  blocked "cloud credentials at $a" "$a" 80
done
```

The list has three IPv4 and three IPv6 addresses. If your cloud uses any other credential address, add it so that it is tested too.